**Briefing: three design rules that limit what the clinical-trial-protocol skill carries between steps**

The clinical-trial-protocol skill, published in Anthropic's anthropics/healthcare GitHub repository, produces clinical trial protocols for devices or drugs through six subskills. A subskill is a markdown file of instructions for one step, and a waypoint is a file in `waypoints/` where analysis data is stored. Three rules determine what is loaded, what each step relies on and what is retained.

**Load instructions only when needed.** Claude is told to read a step's subskill file at the moment that step executes and never before, and then to execute all instructions within it. For example, `references/03-protocol-intervention.md` is read when Step 3 executes. The skill's stated reason is that pre-reading all subskills "wastes context and memory".

**Keep steps independent.** Every subskill is designed to take its input only from waypoint files, not from conversation history. It should not depend on conversation context left by earlier steps, it should deliver complete output in a single execution, and it should be runnable standalone.

**Summarize aggressively.** Under the data minimization strategy, a step retains at most the top 5-10 results, key facts and IDs such as NCT numbers (trial identifiers) and endpoint types, and a rationale of 2-3 sentences. It throws away lower-ranked search results and the raw results of queries to the MCP (Model Context Protocol) server used for research, which are not needed after analysis. Full FDA guidance text is not retained either; only excerpts and citations survive.